A craft-marketplace seller tool has Claude upload product pictures through a browser running in a separate container. The developer configured `BetaNodeFilePolicy`, saw no warnings from the SDK, and assumed uploads were confined. The tool uses the beta browser toolset in the Claude TypeScript SDK with `claude-opus-5-6`.

The silence means nothing, because the SDK can't detect that a browser is remote. `BetaNodeFilePolicy` (`BetaLocalFilePolicy` in Python) checks paths on the filesystem of the process running the SDK, while a remote browser reads and writes its own filesystem.

For this setup, `file_upload` should stay off, which is its default, unless the driver checks upload paths where the browser runs using a `BetaFilePolicy` of its own. The remote browser should also refuse downloads, unless its own host has the confined download setup.